**Element targeting in Anthropic's browser-use-demo**

Locating an element on a web page reliably and calculating its coordinates are tasks that Microsoft Playwright already has an approach for. Anthropic's browser-use-demo, a quickstart in anthropics/claude-quickstarts for browser automation with Claude, took that approach as inspiration when its own element finding and interaction code was written. The changelog credits Playwright's element interaction patterns in general rather than one specific Playwright file. The code, modified on 9/23/25, lives in `browser_use_demo/browser_tool_utils/browser_element_script.js`.